**Plan: run `ant auth login --admin` on my laptop and paste the token into our deploy pipeline's secrets so it can call the Claude Admin API. Any objections?**

Yes. That command is the interactive route, and the access token you export from it is short-lived. Nothing renews it in `ANTHROPIC_AUTH_TOKEN`, so your pipeline would start getting 401 responses once it expires.

For CI and other non-interactive workloads, mint the `org:admin` token with Workload Identity Federation (WIF) and skip the interactive login. The token goes in the `authorization: Bearer` header, and the SDK's default client reads it from `ANTHROPIC_AUTH_TOKEN`. Leave `ANTHROPIC_API_KEY` unset in the job, because the SDK and the `ant` CLI use that key in place of the token while it is set.